**Turning off one security check in Claude Code while keeping the rest**

Suppose a developer wants pattern warnings on edits and reviews on commits, but no diff review after every turn. Claude Code's security-guidance plugin allows this through an environment variable: `ENABLE_STOP_REVIEW=0` removes only the end-of-turn review. The other two layers can be dropped the same way. To stop the review of Claude's commits and pushes, set `ENABLE_COMMIT_REVIEW=0`, and to stop the string match on each edit, set `ENABLE_PATTERN_RULES=0`.